On his first day with a new workstation, a graduate student wants proof that the sequencing pipeline runs end to end before he feeds it real patient samples. He also wants to know whether he can grab lunch while it runs.

For nf-core/sarek 3.7.1, the variant-calling pipeline documented in Anthropic's Bio-Research plugin, a built-in test run answers both questions:

```bash
nextflow run nf-core/sarek -r 3.7.1 -profile test,docker --outdir test_sarek
```

The `-profile test,docker` option combines the test profile with the Docker profile, and `--outdir test_sarek` sends the results to a folder named `test_sarek`. According to the plugin's sarek reference, the run is expected to take about 20 minutes, and it creates aligned BAM files and variant calls. If both appear in `test_sarek`, he has seen the expected outcome.